In June, an online auction house backed up the database of its self-hosted Claude Managed Agents deployment. In July, it rotated the server's encryption key. Now the June backup is being restored, and the developer plans to paste the June key over the July one.

A server running on that restored database needs both keys, each in its own setting, in the server's Secret or `.env` file:

```bash
CMA_STORE__CREDENTIALS_ENCRYPTION_KEY=<newest-key>
CMA_STORE__CREDENTIALS_ENCRYPTION_KEYS_RETIRING=<key-at-backup-time>
```

For the auction house, the July key is the newest and stays in `CMA_STORE__CREDENTIALS_ENCRYPTION_KEY`. The June key, which the server had when the backup was taken, belongs in `CMA_STORE__CREDENTIALS_ENCRYPTION_KEYS_RETIRING`. The developer sets both before starting the old server. This step applies only when the key was rotated after the backup.